**Changing a one-answer field into a many-answer field**

A developer at a language school built a Model Context Protocol (MCP) server whose sign-up form asks which day a student can attend. Students now want to tick more than one day, and he wonders whether adding more options is enough.

The field's shape has to change. In MCP elicitation forms (`elicitation/create`, schema version 2026-07-28), the single-select schemas, `TitledSingleSelectEnumSchema` and `UntitledSingleSelectEnumSchema`, declare `type: "string"`, and their optional `default` is one string. The multi-select schemas, `TitledMultiSelectEnumSchema` and `UntitledMultiSelectEnumSchema`, declare `type: "array"`, and their optional `default` is an array of strings.

Before, with one day:

```json
{ "type": "string", "enum": ["Mon", "Wed", "Fri"], "default": "Mon" }
```

After, with several days:

```json
{
  "type": "array",
  "items": { "type": "string", "enum": ["Mon", "Wed", "Fri"] },
  "default": ["Mon"]
}
```

Even a lone preselected day is written inside brackets once the field is multi-select.